A refused request is what Linked billing (beta) produces whenever Anthropic can't bill the customer for a customer-paid call. The Claude API rejects the call and never shifts the charge to the developer. To get the work done anyway, the developer can send the same request again as one that it pays for. That retry isn't open to a developer whose organization Anthropic has limited to billing customers.